An invoicing assistant for freelancers needs logins to several outside services. Its developer keeps the tokens in a config file, edits it by hand whenever one changes, and is sketching a script to renew the OAuth ones.

Vaults in Claude Managed Agents exist to hold credentials. A vault can be created and later archived, and credentials can be added to it and rotated. OAuth refresh is covered as well, with a defined shape.

Her routine maps onto those operations. She creates a vault and adds the service credentials. When a token is replaced, she rotates the credential. A vault that is no longer needed gets archived. For services reached through the MCP connector, credentials are injected from a vault at the session. Before writing the renewal script, she should read the OAuth refresh shape at `https://platform.claude.com/docs/en/managed-agents/vaults.md`.